For a text version of the Agents card in its pane, the Abo Fles plugin from the Claude marketplace offers a per-agent rundown of the session. Every agent gets a single line with time, side, status, confidence, model and effort, tokens, dollars and savings, and a totals line accompanies them. The listing gives this output to the following command:

```
/history
```